Stored request bytes, whether they came from a database, middleware or an earlier call, can be replayed exactly while remaining readable in Go. The Anthropic Go SDK does this in two steps on a `MessageNewParams` variable. One call populates the struct so its fields can be inspected, and a second pins the raw JSON so that `json.Marshal` reproduces it instead of the fields. Those calls are `UnmarshalJSON` and `param.SetJSON`; the latter needs SDK v1.20.0 or later. Omit the first call for values that are themselves unions.

```go
var params anthropic.MessageNewParams
if err := params.UnmarshalJSON(b); err != nil {
	panic(err)
}
param.SetJSON(b, &params)
```